**The fake teammate named "bot"**

A car-repair chain's diagnostic helper turns mechanics' notes into customer-friendly explanations with the Claude API. The developer's plan is to invite a made-up team member called "bot" so that the deployed program has some identity other than his own.

A Claude Console organization has a purpose-built answer: the service account, an identity for a program instead of a person. Service accounts sit in the organization alongside members and Developer API keys.

Code acts as a service account in either of two cases: when it uses Workload Identity Federation, or when it uses a service account key. The developer drops the pretend teammate, sets up a service account for the diagnostic helper, and has the deployed code authenticate by one of those two methods.